**`--proxy-authorization-command`**

`--proxy-authorization-command <command>` is a flag of the Claude Code self-hosted runner, the process that executes cloud sessions on your own hosts (self-hosted environments are in public beta on Team and Enterprise plans). The runner executes the given shell command for every connection to your egress proxy and sends the trimmed stdout as the `Proxy-Authorization` header value. The matching variable is `SELF_HOSTED_RUNNER_PROXY_AUTHORIZATION_COMMAND`, and the setting is unset by default. It needs `HTTPS_PROXY` or `HTTP_PROXY` and Claude Code v2.1.238 or later. It can't be combined with `--proxy-authorization-file`.

```
--proxy-authorization-command /usr/local/bin/print-proxy-auth
```